Claude Opus 5.6's time estimates rest on the approximate writing speed that the API reports to it in a system prompt note, and they are rough. When the model is given a task, its estimate usually assumes that the model itself carries out the work. Plans it drafts might also omit timelines and waiting periods, with a rollout as a typical case. A developer who needs a timeline should ask for one and say who will do the work.